**Q: I assume the Clerk plugin for Claude only helps with the sign-in screen, and I'm on my own for sessions and locking down routes. Correct?**

No, the Clerk plugin covers more than that. According to its Claude marketplace listing, the plugin gives access to up-to-date Clerk SDK snippets and implementation patterns in three areas: sign-in flows, session management and route protection. Sign-in is therefore one of three topics named, and the two that you expected to handle alone are the other two. The listing describes two kinds of material for them: snippets, which are short pieces of code for Clerk's SDK (software development kit), and implementation patterns. The description of the snippets as up to date is the listing's own claim.